**Q: Inputs for the `anthropic_beta_deployment` data source?**

A: There are three, and all are optional. `deployment_id` is a String holding the unique identifier of the Claude Managed Agents deployment, which is a configured instance of an agent. `find_one_by` is a nested set of filters, such as `agent_id` or `status`. `betas` is a List of String with extra values for the `anthropic-beta` header. The remaining top-level attributes of this data source in the Anthropic Terraform provider (`anthropics/anthropic`, public beta) are read-only. A lookup by identifier looks like this:

```hcl
data "anthropic_beta_deployment" "example" {
  deployment_id = var.deployment_id
}
```